Claude Sonnet 4.6 (`claude-sonnet-4-6`) and Claude Opus 4.6 (`claude-opus-4-6`) do not think unless a Claude Messages API request sets the `thinking` parameter. Each accepts two forms of it. Adaptive thinking lets Claude determine when and how much to think. Legacy manual extended thinking gives a target number of thinking tokens in `budget_tokens`. The two values look like this:

```json
{"type": "adaptive"}
```

```json
{"type": "enabled", "budget_tokens": 10000}
```